**When I ask the lead to spawn teammates in Claude Code, can I give each one its own permission mode, say a stricter one for the reviewer?**

Not at spawn time. One current limitation of agent teams, which are experimental in Claude Code, is that there are no per-teammate permission modes at spawn. You can't choose one mode for one teammate and a different mode for another as the lead session creates them. If your real goal is fewer permission prompts from teammates, pre-approve common operations in your permission settings before spawning them.